In the Python SDK, `client.beta.organization.claude_tag.bundles.credentials.create` adds a credential to the Claude Tag Bundle whose ID is passed first. This call stores a Google key with read-only Cloud Storage scope and prints the new ID. It uses the Claude Tag API, a beta for Claude Enterprise organizations only.

```python
from pathlib import Path
import anthropic

client = anthropic.Anthropic()

credential = client.beta.organization.claude_tag.bundles.credentials.create(
    "capp_011CZkZjLP1cWxj5EtMmdgbq",
    display_name="Cloud Storage reports",
    allowed_hosts=["storage.googleapis.com"],
    auth={
        "type": "gcp_service_account_key",
        "key": Path("service-account-key.json").read_text(),
        "scope": "https://www.googleapis.com/auth/devstorage.read_only",
    },
)

print(credential.id)
```